Before blocking time on her calendar, a general counsel at a hardware manufacturer wants to know what setup will ask for and in what order, so she can have the right papers ready. The `cold-start-interview` skill in the `employment-legal` plugin (anthropics/claude-for-legal) follows a set sequence. Part 0 comes first and covers her role and her integrations. Next are the footprint questions: which states and countries have employees, what triggers a hiring or termination review, and what the company's severance practice is. The skill then reads the seed documents, which are the handbook and three termination memos. From there it builds the jurisdiction-specific escalation table, and finally it writes the plugin's configuration file, CLAUDE.md. She should therefore have the handbook and three termination memos at hand when she runs `/employment-legal:cold-start-interview`.